**Q: I saw something called Spinach AI in the Claude marketplace. What is it for?**

Spinach AI is a plugin listed in the Claude marketplace on claude.com, and its job is to connect Claude to your Spinach AI meeting history. The listing gives Spinach AI the tagline "The system of action for conversation data." The conversation data that the listing goes on to describe comes from meetings: summaries, key decisions and action items from your team syncs. The plugin's page, at https://claude.com/marketplace/plugins/spinach-ai, has an "Add to Claude" button.